The Zillow plugin for Claude searches millions of U.S. homes and rentals, according to its listing in the Claude marketplace. That listing names six things a search can be filtered by: price, home type, commute time, schools, pets and amenities. The stated coverage is the United States, and it includes both homes and rental properties.